**Questions and Answers: How Pulpit AI Uses Claude**

Pulpit AI is a tool for pastors that turns sermons into content. These answers draw on Anthropic's case study of the company.

**Who proposed Claude, and why was it chosen?**
Andy Waters, the CTO of Pulpit AI, suggested trying Claude, Anthropic's AI model. He explained the decision in these words: "We chose Claude for its superior ability to parse theological ideas without sounding robotic or obviously written by AI."

**Did customers see a difference?**
Waters said that they did. In his account, customers noticed the improvement and remarked that Claude sounds human and can adopt the "voice" of the preacher.

**How much work did the integration take?**
By Waters's description, it was quick and the outputs were of high quality. He said that it needed minimal prompt engineering, meaning little effort spent crafting the instructions sent to the model.

**How does Pulpit AI decide which parts of a sermon become video clips?**
In the video clip selection feature, Claude works from the sermon transcript. It analyzes the text to find impactful moments, and the resulting clips are given appropriate titles and categories.

**Does the tool help with the preaching itself?**
Yes. Pastors can get AI-powered feedback on their sermons through Pulpit AI. The suggestions cover matters such as clearer introductions or future ideas.